A market-research dashboard has a Stop button that sends `user.interrupt` to its Claude Managed Agents (beta) session. Testers press it during a big competitor survey, yet the survey isn't over. The developer's next idea is to aim an interrupt at each worker thread.

The survey is a workflow run, the execution of a dynamic workflow the agent wrote, and interrupts don't end runs. A `user.interrupt` with no `session_thread_id`, or one that names the primary thread, stops the agent's turn and leaves every run open. An interrupt naming one of a run's threads stops nothing, so the per-thread plan won't work. No event that the client sends ends a run.

To finish the job, the button's handler should follow up with a `user.message` asking the agent to stop its runs.